`attributed_view_allowed` is a required boolean on the `claude_insights_report_sharing_updated` activity in the Claude Compliance API feed (`GET /v1/compliance/activities`). The activity concerns a change to who a Smart Report, an aggregate usage analysis, is shared with, and it identifies the report through `report_id`, such as "insr_01HX...". The boolean says whether, after the change, the members the report is shared with may open the rendering that attributes findings to individual members.